**Worked example: from a chat page to a personal domain with WeInc**

Consider a baker who has been drafting a menu page in a conversation with Claude and has added the WeInc plugin. WeInc appears in the Claude marketplace's Websites category, and its listing promises a live website with its own link in seconds, starting either from a business description or from a page pasted from the chat. The plugin is made by WeInc, which holds the Verified developer tier, meaning that Anthropic has verified the developer's identity.

First, the baker types "give me a link to share this". The chat already holds a page, so this request falls under put-page-online. That item is designed for cases where a page, artifact or HTML is present and the user says something like "host this", "put this online" or "publish this page". It saves the exact page from the chat to WeInc.

Next, the baker wants a better address and asks "is this name available". This is the situation own-domain is built for: a user who wants the site on its own address. Related requests include "get a domain", "use my own domain" and "I want a proper link". According to the WeInc listing, the plugin lets the user both check a domain and connect their own.